A trivia-night host named Devon built a voice sidekick in Python with Claude and ElevenLabs. He asks about a mountain, gets an answer, then says "And how tall is it?" The sidekick has no idea which mountain he means.

His request to `claude-haiku-5-5` contains only the newest transcription, like the single-turn examples in the Claude Cookbook's ElevenLabs voice assistant notebook:

```python
messages=[{"role": "user", "content": transcription.text}]
```

The notebook lists conversation state as a challenge that a production voice assistant has to solve beyond basic streaming. The application must maintain the conversation history across turns so that Claude can reference previous context. Devon's code therefore needs to keep the earlier exchanges and not just the latest utterance.

The Cookbook script `stream_voice_assistant_websocket.py` demonstrates this: it offers Claude streaming with conversation history inside a continuous conversation loop.